When work with an AI agent produces non-functional code, the countermeasures that one Claude marketplace plugin offers are TDD (test-driven development) and structured debugging loops. When the problem is architectural decay, it offers specs, architecture review and codebase design skills instead. These two pairings of failure mode and remedy are stated in the listing for Matt Pocock's Skills.